In Claude Code's fullscreen rendering, scrolling quickly with the mouse wheel makes the scroll speed increase, and this acceleration is on by default. If you prefer the same scroll rate for every notch of the wheel, add `"wheelScrollAccelerationEnabled": false` to a settings file. All four kinds accept it, including `~/.claude/settings.json` and a project's `.claude/settings.json`. Setting it to `true` restores the accelerated behavior.